**What status do Claude API thinking errors return?**

*Writing an error handler. Which status and type for malformed thinking requests?*

HTTP 400, with the type `invalid_request_error`. Thinking is the reasoning that Claude does before answering, returned in `thinking` blocks, and these mistakes with it all produce that response:

- Thinking blocks that were modified
- A `signature` that is invalid or missing
- A thinking block placed in a `user` message
- `cache_control` set on a thinking block
- A request whose final assistant message ends with thinking
- Adaptive thinking sent to a model that lacks it
- `budget_tokens` sent with adaptive thinking
- A `display` value that isn't accepted

Since the status and type match across these cases, use the message text to tell them apart.